Halfway through a job, a video-captioning agent on Claude Opus 5.6 receives a new operator instruction, added after the newest user message:

```json
{
  "role": "system",
  "content": "Draft mode is off. You can publish captions."
}
```

An adapter written for several AI vendors assumes that system text belongs at the top. It lifts the message out of `messages` and appends it to the Claude API's top-level `system` field.

On Claude models with preserved thinking, that move makes the thinking already in the conversation invalid. The top-level system prompt is meant to stay the same on every request, so the altered request fails the prefix check and can get a 400 error. The adapter should leave a `role: "system"` message exactly where the caller placed it, on this request and on later ones.